Hana, a graduate student, has built several email automations in Anthropic's email-agent demo. Her notifications now ping all day, and she has trouble telling her automations apart.

The best practices in the demo's listener-creator skill cover her situation. Listeners are TypeScript files with a `config` and a `handler`, and the skill's advice for them includes:

- **Filter early**: return as soon as an email fails basic criteria such as the sender.
- **Clear IDs**: give each listener a descriptive, unique ID.
- **Error handling**: wrap context method calls, such as `context.starEmail`, in try-catch when appropriate.
- **Notify wisely**: notify only when something is truly important.

Early filtering looks like this line at the top of a handler:

```typescript
if (!email.from.includes("example@email.com")) return;
```

For Hana, that means distinct IDs, a sender check first, and `context.notify` reserved for messages that warrant it.